**One time limit for every connected tool**

Marcus administers developer workstations and has seen a tool call in Claude Code still running the following morning. He wants a single ceiling for all external integrations, without editing each one's configuration.

The integrations are MCP (Model Context Protocol) servers, and the environment variable `MCP_TOOL_TIMEOUT` limits how long an MCP tool call can run across servers. When the variable is unset, Claude Code's limit is about 28 hours, long enough for a call that keeps reporting progress to last all night.

The value is in milliseconds. For a one-hour ceiling:

```bash
MCP_TOOL_TIMEOUT=3600000 claude
```

One exception affects Marcus's rollout. A `timeout` field in an individual server's configuration entry overrides `MCP_TOOL_TIMEOUT` for that server.